**Q: I thought I saw that the Klaviyo plugin in the Claude marketplace has create tools for flows, lists and segments, like it does for campaigns. Does it?**

It does not list any. For flows, lists and segments, the Klaviyo plugin in the Claude marketplace shows two tools each, and all six begin with `get_`. Flows have `get_flows` and `get_flow`, lists have `get_lists` and `get_list`, and segments have `get_segments` and `get_segment`. Each pair follows the same pattern of a plural name and a singular name. The only tools among the plugin's 24 whose names begin with `create_` are `create_campaign` and `create_profile`.